**Recovering from a bad model setting in an Agent SDK app**

An application built on the Agent SDK chooses its model in code: `ClaudeAgentOptions(model=...)` in Python, or the `model` field on `Options` in TypeScript. If that model is unrecognized or unavailable to the account, the text "There's an issue with the selected model" arrives without the hint that the Claude Code CLI appends, since the setting is programmatic. To show users a model picker or retry of your own, handle the structured error named `model_not_found`.